`origin` is a field on `UserMessage`, the Python Agent SDK's dataclass for user input, and its type is `MessageOrigin | None`. It reports the provenance of the message and is populated on injected turns, for example task notifications and peer messages. When the Claude Code CLI did not attribute the message, the value is `None`. The field requires Python Agent SDK 0.2.137 or later.

```python
origin: MessageOrigin | None = None
```